Priya runs a research agent that splits its work across several child threads, and her dashboard shows one light for the whole session. She wants a row per thread without opening a connection for each one.

Claude Managed Agents (beta) on Amazon Bedrock reports thread state through `GET /anthropic/v1/sessions/{session_id}/events/stream` with four events:

- `BetaManagedAgentsSessionThreadStatusRunningEvent`: the thread has begun executing.
- `BetaManagedAgentsSessionThreadStatusIdleEvent` (`session.thread_status_idle`): the thread has yielded and awaits input.
- `BetaManagedAgentsSessionThreadStatusTerminatedEvent`: the thread has ended and accepts no further input.
- `BetaManagedAgentsSessionThreadStatusRescheduledEvent`: the thread hit a transient error and is retrying automatically.

Every one of these events goes out on the thread's own stream. When the thread is a child thread, the event is also cross-posted to the primary stream, so Priya can fill in all her rows from that one connection. A rescheduled thread retries without her help, so she can label it "retrying" instead of "failed".